Every two weeks the priorities of Dario's team shift. As scrum master, he wants the project notes given to their coding assistant to say what the team is working on right now, alongside the long-lived conventions.

The sample project-level CLAUDE.md in Anthropic's guide "Scaling agentic coding across your organization" ends with a heading for that purpose, Current Sprint Focus:

```markdown
## Current Sprint Focus
- Implementing distributed task execution
- Focus on fault-tolerance and recovery patterns
- All scheduling logic requires unit tests + integration tests
```

Its three bullets illustrate three things to state. One names what the team is currently building, which in the sample project is distributed task execution. Another gives the priorities, here fault-tolerance and recovery patterns. The last sets a testing requirement for certain logic: all scheduling logic needs unit tests plus integration tests. Dario can write his team's present work, priorities and test expectations in the same pattern.